**Replay: the answer to `thread_not_found`**

Replaying means sending a conversation again, from your application's own copy, in a new create request that starts a fresh Claude Messages API message thread. After a 404 `thread_not_found` error on an async tool result, replay with the result included. It works because a create request accepts every result that a request without `thread` accepts. The fix may not last: the new thread can expire too, and on some threads each request with a later result returns the error again.